Setting **Inspect** to **Only selected roles** lets a Claude Enterprise organization try Inference hooks, which hold requests for an AI security server's verdict, on part of its membership first. Turn on **Limit by role**, choose that value, and pick roles in the dialog box that opens. A member is then inspected only when set to **Custom roles** and assigned one of the picked roles. Someone set to **User**, **Owner**, **Primary owner** or any other role is skipped, even when that person is assigned a picked role.